**Questions and answers: batches, JSON data and types in the Anthropic Ruby SDK alpha**

*When could Ruby programs first use message batches through the Anthropic Ruby SDK?*
Support for the Message Batches API was added to anthropic-sdk-ruby in version 0.1.0-alpha.1, released on 2025-04-08. That version also covered the endpoint for deleting a message batch.

*Did that version understand JSONL?*
Yes. JSONL is a text format with one JSON value on each line, and 0.1.0-alpha.1 added both general JSONL support and JSONL uploads. Streaming uploads came in the same release.

*Were there limits on which JSON values the SDK could encode?*
The 2025-04-08 release allowed all valid JSON types to be encoded.

*How could a model object be turned into JSON?*
The base model class received a `to_json` implementation in 0.1.0-alpha.1:

```ruby
json = model.to_json  # model is an SDK model object
```

*What else changed for working with objects in Ruby?*
Unions, types whose value can be one of several variants, were implemented. The client supported rightward assignment and produced better `.inspect` output.

*Did the gem include type information?*
From 0.1.0-alpha.1, typing manifests were bundled with the gem release. For users of Sorbet, the Ruby static type checker, `AnyHash` types were accepted consistently in parameter positions. Solargraph generics were supported as well.

*Was any of the typing work breaking?*
One part was. The Sorbet type definitions moved to tagged enums, and that change was listed as breaking, so Sorbet-checked code written earlier could need updates.